Forty minutes into a meeting, a packaging manufacturer's developers are still debating whether the design group's Claude account or the factory group's should be used. The link from the vendor of their Claude-based quoting tool was issued before the meeting began.

They are working in the wrong order. A vendor's link to the Verification Portal, Anthropic's site for applying to programs such as Enterprise Frontier Safeguards (in beta), lasts about an hour. The first action after opening it is signing in to an organization, so a company with more than one Claude organization chooses the one that applies before it opens the link. The developers finish the debate, settle on one organization and line up someone who holds its Organization Admin role. Only when all of that is ready do they ask the vendor for a new link and open it.